**Q: My order-lookup tool feeds a database query, so malformed arguments break things. Our Claude model only allows `auto` or `none` for `tool_choice`. How do I get the call made, with valid inputs?**

Those are two goals, and on a Claude model without forced tool use each has its own technique on top of `tool_choice` `auto`.

For valid arguments, turn on strict tool use, which keeps tool inputs schema-valid.

For getting the order-lookup tool called, request it by name in a `user` message, for example "Use the order-lookup tool to find this order." Then have your code check that Claude actually called it, since a request in a message steers Claude and doesn't force the call.

Going back to `{"type": "any"}` or `{"type": "tool", "name": "..."}` only produces a 400 `invalid_request_error` from the Claude API on these models.